**Changing the subscription currency of a Claude Pro, Max, or Ultra plan**

A subscription currency change on a Claude Pro, Max, or Ultra plan purchased on the web takes three steps, in this order:

1. Mark the plan to cancel at the end of the current term.
2. Wait until that term has ended.
3. Purchase a new Pro, Max, or Ultra plan.

The newly purchased plan is billed in whichever currency, or currency options, new subscribers in the same region receive.